**I figured `ant apply` was all-or-nothing, so a red job leaves no state worth saving. True?**

No. When the `ant` CLI's `ant apply` fails midway, the Claude API resources it already created are written to `claude-lock.json`, the lockfile mapping your files to resource IDs. Your CI job should therefore commit that file to the default branch whether the apply passed or failed.

Losing it has one of two results. The next run has no record of the new resources, so it creates them a second time, and that includes scheduled deployments. If the earlier run had also updated an existing resource, the next run refuses to apply instead. In GitHub Actions, `if: always()` on the commit step makes it run after a failure.